Hiroshi runs cloud operations for a retailer that uses Claude Platform on AWS. A colleague sent him a command for listing skills that relies on an Anthropic API key, but what Hiroshi has are AWS credentials and a workspace ID.

On Claude Platform on AWS, the List Skills call goes to a regional host and is signed with SigV4, the AWS request-signing scheme that curl applies through `--aws-sigv4`:

```bash
curl https://aws-external-anthropic.$AWS_REGION.api.aws/v1/skills \
    -H 'anthropic-version: 2026-10-21' \
    --aws-sigv4 "aws:amz:$AWS_REGION:aws-external-anthropic" \
    --user "$AWS_ACCESS_KEY_ID:$AWS_SECRET_ACCESS_KEY" \
    -H "x-amz-security-token: $AWS_SESSION_TOKEN" \
    -H "anthropic-workspace-id: $ANTHROPIC_AWS_WORKSPACE_ID"
```

The region appears twice, in the hostname and in the signing string. The access key ID and secret go in `--user`, joined by a colon. The session token goes in the `x-amz-security-token` header, and the workspace ID goes in `anthropic-workspace-id`. The path remains `/v1/skills`.